**Q: Hunting for something like a "usage" or "cost" scope on my Enterprise Admin API key so I can call the Usage and Cost Analytics API. What am I missing?**

The scope you want is `read:analytics`. It lets the key read token usage and cost reports through the Usage and Cost Analytics API. The same scope also opens the Claude Enterprise Analytics API, where you read engagement, adoption, cost, and usage reports, so one selection serves both APIs. If your reporting job also needs members' spend limits, a single key can hold `read:analytics` together with `read:spend_limits`. Don't expect `read:org_audit` to work for this, as it doesn't cover the analytics APIs.